**Q: What does morning-plant-pulse do at 4am if it can't reach the tools that publish the dashboard?**

The `morning-plant-pulse` skill in the Claude for Manufacturing plugin checks for the `Artifact` and `ArtifactData` tools on every run. When they are unavailable, including on an unattended run, Claude is told to give the page in the conversation, add its placement line (*"save it over yesterday's"*), and state "the dashboard was not updated." The day record, which is the skill's record for that production day, still appears in the structured output, marked not stored. In this situation the skill forbids three words as claims about what happened: "updated," "scheduled" and "shared."